**Tool loops and their thinking rules**

A tool loop on the Claude API can run with thinking, because Claude's thinking works together with tool use. The combination has rules of its own, and they fall into four areas. One determines which blocks the application sends back to the API. Another addresses changes made during a turn. The third concerns tool choice, and the fourth describes where thinking appears in the loop.